**Where to put the limit for company-deployed hooks**

Greta, a university IT administrator, deploys Claude Code hooks that send HTTP requests to a campus service. She wants to cap which environment variables those requests can place in headers, and her first thought is to add the limit to a project's settings file.

The key is `httpHookAllowedEnvVars`, and its location determines what it covers. To cover HTTP hooks that an organization deploys, set it in managed settings. Setting it in any settings file covers other hooks. Greta's list therefore belongs in managed settings:

```json
{
  "httpHookAllowedEnvVars": ["MY_TOKEN", "HOOK_SECRET"]
}
```

The arrays merge across settings files, so a covered hook is checked against the merged list. It can use a variable only if that merged list and the hook's own `allowedEnvVars` both name it.